Grant writers at an environmental charity run long investigations in claude.ai, always from chats inside the project for a given funder. The developer allocating costs notices that some of the money shows up under no project at all, and assumes someone worked in the wrong place.

Nobody did. The allocation comes from the Usage and Cost Analytics API, grouped by project and project tag, a beta feature with the header `analytics-usage-cost-2026-08-24`. For claude.ai Research, part of each run's cost is reported in rows that have no project ID, and therefore no tag value. The chat's own messages are still counted under the chat's project.

A funder's project row thus includes the conversation but not the whole cost of the Research runs. The developer should treat the no-project rows as expected and keep them in the organization's total.